**What not to delete before retrying MCP tunnel setup**

After a failed setup, wiping stored state to start clean is a mistake on a Claude Enterprise MCP tunnel. That state may include a certificate authority (CA) the tunnel already has, which a repeated setup run retains. This warning covers research preview tunnels from release 3.0.0 on. With Helm or Argo CD, the item to leave in place is the Secret called `mcp-tunnel` (or your own install name); with Docker Compose, it's the `data/` directory.